A new hire at a language-tutoring platform inherits a folder holding one old copy of Anthropic's file of qualifying companies, with no note on which edition it is. He plans to post it on the company wiki.

That file is the Enterprise Frontier Safeguards (EFS) eligibility list, and it comes in versions. Onboarding needs the newest one. The platform downloads each version a single time and stores that version's ID. Access opens once the platform is approved and has accepted the EFS terms.

The wiki plan has to go. The list is confidential under the platform's Agreement with Anthropic: it may be used only to check eligibility, and shared only with people inside the organization who need it for that work. He fetches the newest version, records its ID, and limits the folder to those people.